Analytics chat, which lets Enterprise plan organizations ask Claude about their usage in plain language, covers Claude Code and Claude Cowork. It can show adoption of either product, the percentage of users who are using Claude Code, and which connectors Cowork users are using. It also answers questions about connectors and skills across the organization, such as "Which connectors are being used?" and "Which skills are being used most?"